Teams that want to bring in an AI coding agent step by step can begin with narrow jobs, such as testing or documentation, before handing it the development of whole features. Anthropic describes this gradual route for a tool that fits into the workflows developers already have by way of the terminal. The tool is Claude Code, which understands a codebase, edits files and runs commands.